**Does adding an authorization server route require a new certificate?**

Each route on an MCP tunnel gets a hostname built from its name and the tunnel domain, so routing Claude Enterprise's OAuth calls to an authorization server introduces one more hostname. Whether a renewal follows depends on the type of certificate in use. Nothing changes if it is a wildcard, as the setup component's certificate is. A non-wildcard one must be replaced by a renewed certificate that includes the added hostname. The certificate to check is the tunnel proxy's server certificate.